Everything that moves through a Claude Enterprise MCP tunnel, content and traffic alike, is the responsibility of the organization operating it. So is replacing three things ahead of their expiry dates: the certificate authority (CA), the server certificate, and the connect token. Protecting the TLS private keys and both tokens (connect and setup) with the organization's secrets-management controls sits in the same place, on the customer's side of the shared responsibility model.